# Troubleshooting: a task ended with no recorded answer

**Applies to:** `run_task()`, the Python agent loop in the Claude Cookbook's latency optimization guide (November 2, 2026) for the Claude API. The loop normally finishes when the model calls a terminal tool, meaning one that records the answer. Every other exit leaves nothing recorded.

**The deadline passed.** The loop sets `deadline = time.perf_counter() + TIME_LIMIT` and passes it to its streaming helper. A `TimeoutError` breaks the loop, and the task counts as wrong.

**The reply was cut off or refused.**

```python
if m.stop_reason in ("max_tokens", "refusal"):  # counts as wrong
    break
```

**The model stopped calling tools.** The first reply without a tool call earns one reminder as a user message. A second such reply ends the task.

```python
recorder = next((b for b in uses if desk_agent.is_terminal(b.name)), None)
if recorder or (nudged and not uses):
    break
```

Here `uses` holds the reply's `tool_use` blocks and `nudged` records whether the reminder was sent.

**The turn cap was reached.** The loop makes at most `desk_agent.TURN_CAP` model calls. One call before the cap, it appends a last-call message, `desk_agent.TURN_CAP_MESSAGE`, to the tool results.

**A tool failed.** This does not end the task by itself. When a result's text starts with `"ERROR: "`, its `tool_result` block gets `"is_error": True` and goes back to the model with the other results.

Before removing a stop, consider what it buys. For the guide's example agent, the turn cap, last-call message and timeout bounded the worst case at almost no cost. If the complaint is a blank screen and not a missing answer, look elsewhere: streaming and showing UI while the model thinks put something on screen sooner, although they left task time unchanged.